# Decision guide: should your team self-host Claude Code cloud sessions?

Claude Code cloud sessions run somewhere other than the developer's machine, by default on Anthropic's infrastructure. Self-hosted environments run those sessions inside your own network instead. They are in public beta for Team and Enterprise organizations, are off by default, and are unavailable to organizations with Zero Data Retention enabled or the HIPAA configuration applied.

**Start from the default.** Anthropic-hosted environments serve most teams better, because there is no infrastructure to run or maintain. Self-host when a network, tooling, or compliance requirement calls for session execution on infrastructure you control.

| Your need | What self-hosting provides |
| :- | :- |
| Sessions must reach internal services, databases, or registries | Sessions run inside your network and reach them without exposing them to the public internet |
| Builds depend on specific compilers, SDKs, or internal CLIs | You pre-install them in the runner image, so every session starts ready to build |
| Checkouts and build artifacts must stay on your infrastructure | They do, but session content still goes to `api.anthropic.com` |

The third row has a limit worth checking early: self-hosting does not keep session content away from Anthropic.

**Count the operational cost.** A runner is the process you deploy to execute sessions. You build and maintain its image, operate the fleet, and control its network.

**Estimate the fleet.** Each runner serves a single owner at a time. The first session it picks up locks it to that session's owner, and it then runs up to `--capacity` concurrent sessions for that owner only. You therefore need at least as many runners as owners you expect to be active simultaneously, where both users and Claude Tag agents count as owners.